A developer at a travel booking company writes Terraform for the agents behind an itinerary planner. Her team has several Claude workspaces, and she can't tell which one will receive the new agents.

With the Anthropic Terraform provider on the Claude API, the answer comes from the credential. Managed Agents resources handled by the default provider block, the block with no alias, are placed in the workspace that the block's credential acts in. At a terminal, that credential is the active `ant` profile, unless a variable such as `ANTHROPIC_API_KEY` takes precedence. She therefore makes sure the active profile is a login for the itinerary team's workspace.

That workspace has to exist before she plans. If it doesn't exist yet and she wants Terraform to create it, she needs two configurations: one that creates the workspace, and a second that runs with a credential for it.